**`timeout` versus request latency (Anthropic Python SDK)**

`timeout` limits how long the Anthropic Python SDK waits for a non-streaming Claude API request, and it defaults to 10 minutes. If the request's latency is longer than that value, the client ends the connection and retries, having received no response. For example, a client created with `Anthropic(timeout=20.0)` behaves this way on a non-streaming call that needs more than 20 seconds.